**Q: I'm new to the Claude API. I enabled adaptive thinking on Claude Opus 5.6 from Java, but when I print the thinking I get an empty string. Did I break something?**

Nothing is broken. The display setting, which governs whether thinking text is returned, defaults to omitted on Fable 5, 5.1 and 5.2, Mythos 5, 5.1 and 5.2, Opus 4.7 and later, and Sonnet 5 and later. Omitted display produces empty thinking text, and Opus 5.6 falls in that group.

To receive summarized thinking, opt in on the adaptive config that you pass to the `MessageCreateParams` builder:

```java
import com.anthropic.models.messages.ThinkingConfigAdaptive;

.thinking(ThinkingConfigAdaptive.builder()
    .display(ThinkingConfigAdaptive.Display.SUMMARIZED)
    .build())
```